**Q: I'm writing one wrapper that updates vault credentials on the Claude API, Claude Platform on AWS and Google Cloud (Anthropic managed). What can be shared, and what has to branch?**

Three headers and the JSON body can be shared. The examples for the beta Update a Credential endpoint on all three platforms send:

```bash
-H 'Content-Type: application/json' \
-H 'anthropic-version: 2026-10-21' \
-H 'anthropic-beta: managed-agents-2026-04-01' \
-d '{"display_name": "Example credential", "metadata": {"environment": "production"}}'
```

Branch on the URL, the authentication and the workspace:

- The Claude API example calls `api.anthropic.com` with `Authorization: Bearer $ANTHROPIC_API_KEY` and names no workspace.
- Claude Platform on AWS calls `aws-external-anthropic.$AWS_REGION.api.aws`, signs with AWS SigV4 and sends the `anthropic-workspace-id` header.
- Google Cloud (Anthropic managed) calls `claude.googleapis.com`, uses a Google access token as the Bearer value and puts the workspace ID in the URL path.